**Two time limits that shape model gateway behavior**

Self-hosted Claude Managed Agents has two server limits that matter when a model gateway sits between the server and the model. Each belongs to a different way of delivering replies, and each explains a case in which long replies fail while short ones succeed.

The first is `limits.stream_idle_timeout`, which defaults to 5 minutes and matters for streamed replies. A gateway that buffers holds a reply back rather than passing it along as it arrives. When buffering holds a streamed reply beyond this limit, the server retries, and it keeps retrying until the turn fails. The failure can cost money, since each attempt might be billed. The remedy is to turn off buffering in the gateway. Where that isn't possible, the operator turns off streaming.

The second is `limits.model_call_timeout`, which defaults to 20 minutes. When replies don't stream, it serves as the target for settings outside the server: the read timeouts of the model gateway and its proxies should match it. An operator who sees only long replies fail without streaming raises those read timeouts to this value.

Suppose a server runs with both defaults. If its replies stream and the gateway buffers one for 6 minutes, the 5-minute limit has passed and retries begin. If its replies don't stream and a proxy's read timeout is 10 minutes, that timeout falls short of the target, and the operator raises it to 20 minutes.